A team running a recipe-scaling service keeps a shared spreadsheet of the setups its agents run in, and the spreadsheet keeps drifting out of date. Before each release, someone wants to see what actually exists and inspect the one that production uses.

In Claude Managed Agents, these setups are environments: named objects holding configuration such as networking, which a session points to by ID. The Java SDK exposes them under the `beta()` namespace, so the platform itself can be asked. `list()` lists the environments, and `retrieve` fetches one by its ID, which starts with `env_`.

```java
var client = AnthropicOkHttpClient.fromEnv();

var environments = client.beta().environments().list();
var env = client.beta().environments().retrieve(environment.id());
```

The first call suits an inventory. The second suits the case where the ID is already known, here taken from an `environment` object created earlier.